Getting no usable answer from Claude doesn't mean that the call was free. If a safety check cuts the response off after output has begun, the request is billed, and for some policy categories a charge applies even with no output at all. Rate limits are stricter still: they count the request whether or not it was billed. These rules apply to classifier refusals, the responses with `stop_reason` set to `refusal`.